Suppose a call in an unattended Claude Code run still needs approval once your permission rules and permission mode have been applied. Claude Code can deny it rather than consult the run's permission host (an MCP tool given with `--permission-prompt-tool`, or a `canUseTool` callback in an Agent SDK app). The exception is a `PermissionRequest` hook, which can still let the call through. This order, with rules and mode first and denial afterward, is what you get by adding `--permission-prompts none` to `claude -p`.